**Checking for signing-secret rotations on Claude Code Security webhooks**

When the HMAC signing secret of a Claude Code Security webhook is rotated, the event is logged under an activity type of its own, and `webhook_id` tells which webhook was affected. To list these rotations through the Claude Compliance API, filter the activity feed on the type `claude_code_security_webhook_secret_updated`:

```
GET /v1/compliance/activities?activity_types[]=claude_code_security_webhook_secret_updated
```